To approve exactly the marketplace-declared command you reviewed when updating a Claude Code plugin, pass its hash. A `claude plugin update` run with `--json` that displays such a command without running it returns a `shownCommand` object containing the command's `sha256`. Rerun from your own terminal, not inside a session, with `--accept-command <sha256>`. This flag replaces `-y`, and the two can't appear together. It needs v2.1.271 or later, and the acceptance covers only that command, plugin, and marketplace catalog.